**A commercial SPIFFE product instead of SPIRE: does the lifetime limit still apply?**

Yes. An organization that issues workload identities with a SPIFFE-conformant product other than SPIRE has to keep its JWT-SVIDs, the signed JWT form of those identities, within the same bound. If a token's lifetime is longer than the federation issuer's configured maximum (1 hour unless configured otherwise), the workload's attempt to authenticate to the Claude API fails. The rejection is made on Anthropic's side, by the token-exchange endpoint used in Workload Identity Federation, regardless of which implementation issued the token.